**Which Claude Code hook events can I use to stop something before it happens, just by exiting 2?**

Several events fire ahead of an action, and exit code 2 cancels it:

* `PreToolUse` blocks the tool call.
* `UserPromptSubmit` blocks the prompt.
* `UserPromptExpansion` blocks the expansion.
* `PreCompact` blocks compaction.
* `PreModelSwitch` blocks the model switch and also shows the hook's stderr to the user.
* `PreSkillShellCommand`, which runs before a shell command in a loading skill, blocks that command.

`PreSkillShellCommand` doesn't stop the skill itself. The skill still loads, but without the output of the blocked command. Other events, such as `Stop` and `PostToolBatch`, also respond to exit 2, each with its own effect.